The night before a bid is due, a construction estimator finds that a subcontractor's quote will not open properly. The file seems damaged, and the sender has gone home for the day.

For corrupted files, the advanced reference of Anthropic's PDF skill (skills/pdf/REFERENCE.md in the anthropics/skills GitHub repository) turns to qpdf, a command-line tool for PDFs. It gives two commands, run in this order:

```bash
# Use qpdf to repair
qpdf --check corrupted.pdf
qpdf --replace-input corrupted.pdf
```

He starts with `qpdf --check` on the damaged quote and follows it with `qpdf --replace-input` on the same file. Both commands take one filename, so he substitutes the quote's name for `corrupted.pdf` in each. The repair happens in a shell, with no Python code involved, which differs from the reference's fixes for encrypted and scanned PDFs.